**Routing Claude's batch requests to their handler**

Writing the batch tool's specification and its `run_batch` handler, which executes each bundled tool call, leaves one step for a Python application using Claude with Amazon Bedrock. A request from Claude that carries the name `batch_tool` still has to reach that handler. An added `elif` case makes the connection, passing `tool_input` along as it is:

```python
elif tool_name == "batch_tool":
    return run_batch(tool_input)
```

The case belongs in the application's main tool dispatcher, the `run_tool` function.